**Turning a recurring booking request into Python code**

Suppose a team asks Claude before every meeting to book a room for eight, with fallback times, and only the date is new. On an MCP server built with the MCP Python SDK, the request moves into a function, and `{day}` takes the place of the date:

```python
@mcp.prompt()
def book_team_meeting(day: str) -> str:
    """Book the team meeting. Give the day as a date like 2027-03-01."""
    return (
        f"Find an available room for eight people at 9:00 a.m. on {day}. "
        "If no room is available at 9:00, try 10:00, then 11:00. "
        "Book the first room you find, "
        "and tell me which room and time you booked."
    )
```

The result is a prompt, or saved message, named `book_team_meeting`.